**What one assistant turn can hold**

The assistant turn is a unit of a Claude API conversation that may be made of several parts. It might include multiple content blocks, as happens when Claude uses tools. It might also include multiple thinking blocks, as happens with interleaved thinking. This is relevant to `clear_thinking_20251015`, the beta context editing strategy that manages `thinking` blocks from earlier assistant turns, since one turn does not always correspond to one thinking block.